**Q: From habit I read "enable thinking" in a Claude API effort error as "set a token budget for extended thinking". Is that what it's asking for?**

It isn't. In these 400 messages, "or enable thinking" refers to adaptive thinking, and no budget is involved. A request gets adaptive thinking in either of two ways: omit the `thinking` parameter, or send it like this:

```json
"thinking": {"type": "adaptive"}
```

The other phrase in those errors is also easy to misread. "Thinking is disabled" isn't limited to the literal `"disabled"` type. It applies equally to `"between_tools"`, which Claude Sonnet 5.5 takes to turn off up-front thinking. A Claude Sonnet 5.5 request with `"between_tools"` and `max` effort therefore gets an error that calls thinking disabled.